Priya, a finance manager at a publishing company, is preparing next quarter's software forecast. The IT team plans to let Claude Enterprise choose a model automatically for each new chat, and she asks whether she should enter a saving, an increase, or a new fee line.

The feature is Auto, the model router announced in beta on December 14, 2026 for eligible Claude Enterprise organizations. It chooses among Claude Haiku 5.5, Claude Sonnet 5.5, and Claude Opus 5.5. Each chat is billed at the standard rate for the model that Auto picks: a chat routed to Sonnet 5.5, for example, is billed at the standard Sonnet 5.5 rate.

Because the bill follows those picks, Anthropic says the effect on cost varies by organization. Priya cannot borrow another company's result as her own forecast.